If nobody is watching a Claude Managed Agents run and a tool call pauses for approval, the right response is `deny`, and answering `allow` to every paused call is never appropriate. The verdict comes from code that the developer supplies, which may consult a person or evaluate a rule of the application's own. In a PHP SDK event loop this can be a small function such as `approve($event)`, whose outcome is mapped with `approve($event) ? 'allow' : 'deny'`.